**Want the hand-built second attempt to stay fast?**

First confirm that you have fast mode on the model you are falling back to, since fast mode on the model that refused isn't the test. Then send whatever beta fast mode requires along with the retry. Once both are true, your retry code for the Claude API can leave the `speed` field in place. Otherwise it should remove the field and let the retry run at standard speed.